**Workspace notes in Claude Tag**

Workspace notes are Claude Tag memory notes that cover the whole workspace instead of a single channel. An organization-wide naming rule is a typical example. Claude adds workspace notes only from public channels, but it can use them in every channel, including private ones. Claude is designed to apply two tests before saving something there: the information should be useful in every channel, and it should be something no channel would mind everyone in the workspace reading.